**Side by side: `setup init` and `setup renew-cert` for MCP tunnels**

One binary covers both provisioning and certificate renewal for MCP tunnels on Claude Platform, a research preview feature. It is called `setup` and is packaged in the `mcp-proxy` image. A Helm deployment leaves its execution to the chart's hooks and CronJobs, while a Docker Compose deployment uses `docker compose run --rm setup <subcommand>`.

| | `setup init` | `setup renew-cert` |
| --- | --- | --- |
| Tunnel | Attaches to an existing one, or creates one when no tunnel ID is supplied | No API calls |
| CA | Generates and registers it | Signs with the stored CA |
| Server certificate | Generates it | Issues a new one |
| Tunnel token | Retrieves it | No API calls |

After those steps, `setup init` writes all of its outputs to the chosen destination.

Two flags appear on both subcommands with identical defaults.

`--output` selects the destination, written as `dir:/path` or `k8s-secret:NAME`. Its default, `k8s-secret:mcp-tunnel`, applies only when the command auto-detects a Kubernetes pod, and outside a pod the flag must be given. The Helm chart does not rely on the default, because it passes `k8s-secret:<release>`.

`--cert-duration` sets how long the server certificate is valid: the first one under `setup init`, and the replacement under `setup renew-cert`. Left unset, it is `2160h`, or 90 days. A Compose operator who wants a 60-day replacement certificate would run:

```bash
docker compose run --rm setup renew-cert --output dir:/data --cert-duration 1440h
```